**Could we enable EFS on a customer's new workspace but leave Access Transparency off, or switch it off after a trial period?**

Neither is possible. When you create a workspace on Claude Platform with Enterprise Frontier Safeguards (EFS) linked to one of your customers, Access Transparency turns on for that workspace permanently. It's one of the changes that EFS brings, so read Anthropic's description of what EFS changes before you create the workspace.

EFS also has a rule against protected health information, which you should read at the same stage. Other parts of this step are just as fixed: the workspace's customer can't be changed or removed, and attaching a customer's key is permanent.